Comparing twelve office-chair suppliers takes a procurement assistant longer than its developer expected. The assistant is able to split a job among helpers, but the logs show it looking up each supplier by itself, one after another.

Those helpers are subagents: separate agents that the main agent launches to handle part of a task. Claude Opus 4.8 tends to spawn fewer of them by default. The behavior is steerable through prompting, so the fix is explicit guidance on when subagents are desirable. For this product, the developer could add:

```text
When a request involves several suppliers, spawn multiple subagents in the same turn to research them.

Do not spawn a subagent for a question you can answer directly in a single response.
```

The first instruction names the work worth delegating, and the second names the work that Claude Opus 4.8 should keep for itself.